**Stopping teammates from starting work on an outdated configuration**

Every few days someone on Tomás's robotics software team copies an old script and starts a new session on last quarter's environment, which has the wrong package list. Reminders in chat have not helped. He wants those new sessions to be impossible rather than merely discouraged.

Archiving is the right tool. In the Claude API, an environment that has been archived cannot be used to create new sessions. Tomás calls the beta Archive Environment endpoint with the ID of the outdated environment:

```
POST /v1/environments/{environment_id}/archive
```

After that, the old scripts can no longer create sessions with that environment. The same rule is a warning: before archiving, Tomás should check that no job he still relies on needs to create new sessions from that environment ID, because those jobs would be blocked as well.